A customized /design-handoff skill, edited from the version in the Design plugin for Claude Cowork, carries its owner's section order, decision-log format and contradiction flags. Sharing it with teammates means every designer on the team writes specs the same way. Reviewers then know exactly where to look, no matter who owns the project.